**Troubleshooting: Get Bundle for Claude Tag returns an error**

*Applies to:* `GET /v1/organizations/claude_tag/bundles/{bundle_id}` in the Claude API's beta organization API. This endpoint retrieves one Claude Tag Bundle, a named set of access for Claude in a Slack channel or workspace.

**Symptom: HTTP 403.** The status alone does not tell you which error occurred, because all four of the endpoint's specific errors share it. Look in the response body at `error.details.error_code`. The specific values are:

- `api_key_scope_missing`
- `claude_tag_writes_not_enabled`
- `compliance_configuration_restricted`
- `organization_level_scoped_api_key_required`

Record the exact value when you log the failure or pass it to a colleague.

**Symptom: an error that matches none of those codes.** Get Bundle, like any method in this API, can also return the Claude API's general HTTP errors. The four codes are therefore not a full list of the ways a call can fail.

**Request details worth confirming.** First, look at the value placed in the path. The `bundle_id` parameter is a string holding the Bundle's identifier, and that identifier starts with `capp_`. A value with no such prefix, such as a display name pasted by mistake, is not a Bundle identifier.

Second, compare your headers with the example values for this endpoint:

```
anthropic-version: 2026-10-21
anthropic-beta: experimental-claude-tag-2026-10-21
```

Both headers are optional. The first is a string, and the second is an array of AnthropicBeta values.